A hobbyist programmer named Tomás is building a recipe chatbot with Claude on Amazon Bedrock. His list of questions keeps growing: how to send a first message, how to carry a chat across several exchanges, how to set standing instructions, and how to get replies that his code can parse.

These basics are the subject of "Working with the API", the first module after the introduction in the Claude Academy course "Claude with Amazon Bedrock". Its lessons are Accessing the API, Making a request, Multi-Turn conversations, System prompts, Temperature, Streaming, Controlling model output and Structured data.

Tomás can begin with the two lessons on access and requests. Multi-Turn conversations addresses his ongoing chats, System prompts his standing instructions, and Structured data his parsing question. A quiz on working with the API finishes the module.